Tuning the explanatory text in a schema over many iterations doesn't invalidate the grammar that the Claude API cached for structured outputs on Claude Haiku 4.5. Take this property:

```json
{ "email": { "type": "string", "description": "The customer's work address" } }
```

Rewriting "The customer's work address" while leaving everything else in the schema alone keeps the cache valid, because only a `description` field changed. Claude Mythos Preview and the other models with a version of 5.5 or lower follow the same rule.